**Profile: Marc Provost on Notability and Claude**

Marc Provost is Chief Product Officer at Notability, whose note-taking app includes Notability Learn, a study feature in which Claude turns a student's notes into flashcards, quizzes and summaries. His remarks in Anthropic's customer story on Notability cover the feature's purpose, the company's internal work and his plans.

On purpose, Provost said: "Notability Learn is like a personal trainer. We wanted to make it easier for students to get ready for exams by removing as much friction as possible." Students were meant to need nothing beyond the notes they had already taken.

Notability's own analysis reports that Learn users remain with the app longer, spend 90% more time in it, and become more accurate on quizzes the more they study with the feature. Provost's colleague Matt Todd, a Senior Engineer, qualified those findings by noting that students who pick up Learn are already more motivated than the average note-opener.

Provost also described how the company works. Notability uses Claude Code and Claude Enterprise to ship projects faster, to create advanced UX flows, and to build internal dashboards that measure the impact of campaigns and releases. He said that what once sat "in one person's head or a buried Slack thread" now lives in one place that Claude reads and writes.

His longer-term vision is a fully agentic version of Learn: "We want to look at notes and previous quizzes to generate the most personalized next step, whether it's a visualization to better explain a specific concept, a burst quiz to go over weaknesses, a quick two-minute explainer to review something on the go."